**What the Sumsub integration does in Claude**

The Sumsub integration for Claude, as its Claude marketplace listing describes it, supports three kinds of work once a Sumsub account is connected. Users can onboard applicants, they can generate verification links, and they can pull live data. That live data covers identities, businesses, transactions, AML (anti-money laundering) screening cases and fraud networks. The listing says all of this happens "in plain language."